Why won't a single run do it all? That question comes from a developer of a wedding-planning assistant whose Terraform file declares a new Claude API workspace and, right below it, the Managed Agents resources meant to live there.

The answer is the order in which Anthropic's Terraform provider works. It authenticates first and plans second, and the credential it authenticated with determines the workspace. The Managed Agents resources of the default provider block, the one without an alias, go into the workspace where that block's credential acts. That workspace has to exist before `terraform plan` starts.

One `terraform apply` therefore can't create a workspace and also manage Managed Agents resources inside it. The developer either points the default block at a credential for an existing workspace, or creates the workspace in a separate configuration that is applied first.